A junior developer, Oyelaran, inherited a spreadsheet full of identifiers for his company's Anthropic organization. He is asked to look up one trusted identity provider, but he cannot tell which value in the sheet belongs in the request URL.

The prefix settles it. In the Claude API, a federation issuer is a registered external OIDC identity provider, and its ID begins with `fdis_`, as in `fdis_01SDCCSbTxrXDpWc1phhtcfK`. The beta Get Federation Issuer endpoint takes exactly one path parameter, the string `federation_issuer_id`, and that ID is what fills it:

```
GET /v1/organizations/federation_issuers/fdis_01SDCCSbTxrXDpWc1phhtcfK
```

Oyelaran picks the `fdis_` value for the provider he needs, not the provider's name or URL. His request must also carry an OAuth access token with the `org:admin` scope, since Admin API keys are not accepted here.